Lena designs the settings screen for a captioning app and has to decide which options users can adjust before a single recording is transcribed. She asks her engineer which settings Zoom's one-call transcription accepts.

In the Zoom AI Services Scribe API, those settings go in the required `config` field of the synchronous request `POST /aiservices/scribe/transcribe`. The Scribe API reference in the Zoom plugin for Claude lists seven common fields for it:

```
language
word_time_offsets
channel_separation
timestamps
output_format
profanity_filter
diarization
```

The reference calls these the common fields and gives their names only, so the engineer checks the accepted values in Zoom's OpenAPI JSON at https://developers.zoom.us/api-hub/ai-services/methods/endpoints.json. Lena should also know that `timestamps` appears in this synchronous list but not in the reference's list of `config` fields for batch jobs.